# Onboarding note: your first week maintaining our Claude Fable 5.2 agents

Welcome to the team. Our agents used to run on Claude Fable 5.1, and a few habits need updating.

First, effort, the Claude API setting for how much the model thinks and how many tokens it spends. Don't reuse the values we tuned on Claude Fable 5.1, or any tuned on Claude Opus 5.5. The levels rank in the same order on every Claude model, but a given level can produce a different amount of thinking, so the effort sweep has to be run again. Begin at `high`, the Claude API default for Claude Fable 5.2, which captures most of the capability gain. Above it the gains are uneven and depend on the task, so let our evals decide any move up or down.

Second, read transcripts with these known Claude Fable 5.2 behaviors in mind:

- A turn ends while work remains.
- A coding agent copies existing code, or reports a problem and leaves it.
- A long agentic turn looks silent to the user.
- A session starts more subagents than the task calls for.
- An agent requests approvals it doesn't need, or holds routine work.
- A request returns `stop_reason: "refusal"`, which marks a safeguard refusal.

Third, be careful how you ship prompt fixes. Adding text to the system prompt, editing a tool description, and deleting lines from the system prompt or from the notes and rules that our agents carry are all changes for new conversations only. A stored conversation resumed after such an edit can fail the prefix check, and on Claude Fable 5.2 a request that fails that check gets a 400 error.